An engineer at a construction firm uploads a site-report helper file by file with a home-made uploader. The manifest is clearly among the files sent, yet the server does not find it. A look at the request shows that her uploader drops folder names and labels the part `plugin.json`.

The Plugins API for Claude Enterprise organizations places files by their part names. When `POST /v1/organizations/plugins` receives individual files in `files[]`, each part's file name is taken as that file's path inside the plugin. The manifest must therefore be labeled `.claude-plugin/plugin.json`, and a skill file something like `skills/account-research/SKILL.md`. Under its bare base name, the manifest is not found.

She has two fixes. If her uploader lets her choose each part's file name, she sets it to the full path. If it does not, she sends the whole plugin as one `.zip` or `.plugin` archive.